Recruiters who had never programmed began building games right away when they were handed their own company's AI coding platform. The tool got the right libraries, created the files and folders, and even wrote the documentation, according to Jeff Wang, who had them try it. The platform was Windsurf, which uses Claude, and Wang's account appears in Anthropic's customer case study, where he concluded, "Anybody can be a developer with this."